`tool_decision` is the Claude Code OpenTelemetry event to query for a detection rule on allowed and denied tool calls and on where each decision came from, such as configuration, a hook, or the user. Its key attributes are `decision`, `source`, `classifier_verdict`, `permission_mode`, and `tool_name`, plus `tool_parameters` when `OTEL_LOG_TOOL_DETAILS=1` is set. A tool call that a hook refused appears with `decision` equal to `"reject"` and `source` equal to `"hook"`, and `tool_use_id` is a key attribute for that case.